A team writing in Rust, Ruby, PHP, Java, C#, Go, TypeScript or Python can get an SDK client for the Anthropic-operated Claude API on Google Cloud, with the caveat that these clients are in beta. Someone working from a terminal can use the `ant` CLI, where no client gets constructed. The one-time groundwork has three parts: subscribing on Marketplace, enabling two services and having an Anthropic organization. The platform in question is Claude Models on Google Cloud (Anthropic managed).